**A critical requirement for accountants using AI chat**

For accounting professionals, seeing the logic, the working and the underlying data behind an answer is a critical requirement, in the words of Anthropic's case study on the accounting software provider Campfire. The feature credited with meeting it is Campfire's chat interface built on Claude, which lays out its reasoning and supplies source data. That interface is called Ember AI.